`allowed_domains` and `blocked_domains` are the lists set on an agent's own `web_fetch` or `web_search` tool in Claude Managed Agents. By October 20, 2026, they were one of two layers of domain filtering. The other layer is the organization's domain restrictions, set on the **Capabilities** page of the Claude Console. A `web_fetch` URL must pass both layers, including a URL reached by a redirect, and the agent receives only the `web_search` results that both layers allow.